An online tutoring company opens a new workspace for each subject on Claude Platform on AWS. Its onboarding job should include each new workspace in an existing telemetry export, and drop it again when the subject is retired.

Telemetry destinations have two IAM actions for this. `AddTelemetryDestinationWorkspace` authorizes `POST /v1/organizations/telemetry_destinations/{id}/workspaces/{workspace_id}`, and `RemoveTelemetryDestinationWorkspace` authorizes `DELETE` on the same route. Each applies to the workspace given in the route.

The destination's **Workspaces** option decides whether these actions are the right ones. They work only on a destination set to **Selected**. If the company's destination uses an **All except** list, the job has to change that list with `UpdateAccountTelemetryDestination`, which authorizes `POST /v1/organizations/telemetry_destinations/{id}` and needs `Resource: "*"`. All three actions carry the `aws-external-anthropic` prefix.